# How time is measured in the Claude Cookbooks latency optimization data

The latency optimization notebook in Claude Cookbooks draws on data timed in two ways, and the file determines which applies.

In `sweep.jsonl` and `baseline.jsonl`, the clock belongs to the service. The fields `secs` and `call_secs` begin with the service's own timing of each request. A step that only the test harness adds is subtracted, and a fixed 0.13 seconds per call is added to stand for the network. `call_first_token_secs` is also service timing: the time to the first generated token, thinking included, plus the same 0.13 seconds.

Counting thinking matters for what a client sees. If a call thinks before it writes, the first token it generates is a thinking token, and nothing readable has reached the client at that point. The notebook therefore estimates a task's first visible token: it adds the first call's thinking, at that call's own rate of output. Each line keeps its timing and output per model call, in `call_secs`, `call_first_token_secs`, `call_output_tokens` and `call_thinking_tokens`, the last being the portion of a call's output tokens that was thinking. These sit beside `correct`, `secs` and the four counts priced in `PRICE`: `input_tokens`, `cache_write`, `cache_read` and `output_tokens`.

In `race.jsonl`, the clock belongs to the client that ran the loop. Seconds run from the start of each request to its last event, network included. Along with the fields of sweep.jsonl, this file carries `call_first_visible_secs`, a direct measurement of each call's seconds to its first text or tool call, and `first_cache_read`, the first call's cache read.